**Resending a linked PDF to an agent**

A new message containing the file is the way to give a Claude Managed Agents session back a PDF or image it dropped. Consider a manual shared by `url` on Monday. An admin disables URL media on Tuesday, the agent continues without the manual, and re-enabling on Wednesday restores nothing. The control behind this is **Allow images and PDFs by URL**, a Claude Console setting limited to the Claude API, Claude Platform on AWS, and Claude Models on Google Cloud (Anthropic managed).